**Sending `claude-opus-5-6` a message with context editing enabled**

To greet `claude-opus-5-6` from Python with the context editing beta switched on, create an `Anthropic()` client, call the messages method under its beta namespace, and print the content of the response.

```python
client = Anthropic()
response = client.beta.messages.create(model="claude-opus-5-6", max_tokens=1024, messages=[{"role": "user", "content": "Hello, Claude"}], betas=["context-management-2025-06-27"])
print(response.content)
```

Context editing is an experimental Claude API feature that could be deprecated or removed. Its beta name does not contain the word "editing": the string to send is `context-management-2025-06-27`.